A fitness coach hired Devon to write a Windows app for live workout classes. The app enters the session without trouble, but the coach's own picture never shows up.

For the Zoom Video SDK for Windows, the Zoom plugin's video-sdk/windows skill handles this in `onSessionJoin()`, the callback for joining a session. It takes two steps: start the local video through the video helper, then subscribe to the user object that represents yourself.

```cpp
void onSessionJoin() override {
    IZoomVideoSDKVideoHelper* videoHelper = sdk->getVideoHelper();
    videoHelper->startVideo();

    IZoomVideoSDKUser* myself = sdk->getSessionInfo()->getMyself();
    SubscribeToUser(myself);
}
```

`SubscribeToUser` is the skill's own helper, which gets the user's video canvas with `GetVideoCanvas()` and calls `subscribeWithView` on it. The skill's troubleshooting table lists a missing `startVideo()` call as the cause of video not showing, and subscribing to the wrong user as the cause of not seeing yourself.